A language-tutoring app gives Claude a way to remember things about each learner. The developer has already set up caching for the tutor's other functions and wonders whether adding the remembering capability calls for a different marker or placement.

It doesn't. The memory tool on the Claude API is a standard client tool, like bash and the text editor, and has no special prompt caching interaction. It follows the usual approach: `cache_control: {"type": "ephemeral"}` on the last entry in the `tools` array caches every definition from the first tool through that breakpoint.

The normal hierarchy still matters. The prompt cache runs `tools` → `system` → `messages`, and modifying tool definitions invalidates all three levels. The developer should therefore keep the tool definitions the same from turn to turn.